An engineering manager named Tomasz is asked by his developers whether an assistant connected to their mobile build service could only look things up, or whether it could run the whole path from code to release. He wants to know how much reach the connection has before he answers.

The Claude marketplace listing for Bitrise MCP states the scope directly: "The Bitrise MCP Server gives AI assistants secure, full access to the Bitrise mobile CI/CD platform." CI/CD means continuous integration and delivery. The description of the access as secure and full is the listing's own claim. The listing ties that access to a purpose, which is managing the entire mobile delivery pipeline conversationally. For Tomasz, the answer according to the listing is that the access is full and the whole pipeline is meant to be handled by talking with the assistant.